**How can I tell from our LLM gateway logs which laptops are running Claude Code with stale managed settings?**

Log the `x-claude-code-managed-settings-checksum` request header. Its value is a `sha256:` hash of the managed settings that the Claude Code session loaded, so a machine whose hash differs from the one your up-to-date machines send is worth checking for old settings. Only Claude Code v2.1.327 or later sends it. At a custom `ANTHROPIC_BASE_URL` or at the proxy in front of a Claude apps gateway, it arrives only when `CLAUDE_CODE_GATEWAY_HINT_HEADERS=1` is set in an admin source of managed settings.

Two warnings apply. Handle the hash as sensitive data, the same way you handle the `managed_settings.resolved_sha256` attribute, and don't use it as a security control.